When someone joins or leaves the support team at a software company, the help desk technician has to change who holds a certain set of Zoom privileges. He wants to automate it: put a person in, take a person out, and see who is currently in.

That job uses the Zoom Roles endpoints for role membership, which have scopes distinct from those that create or edit roles. The Zoom plugin's granular scopes reference, in Anthropic's knowledge-work-plugins repository, gives these base OAuth scopes: `role:write:member` for Assign a role, `role:delete:member` for Unassign a role, and `role:read:list_members` for List members in a role. It lists each one with `:admin` and `:master` variants too, such as `role:write:member:admin` and `role:delete:member:master`. His script needs a scope for each of the three calls.